An agent running on Amazon Bedrock that has to look up information online cannot rely on the built-in web tools of Claude Managed Agents (beta), because that platform offers neither web search nor web fetch. To search the web there, the agent can go through Amazon Bedrock AgentCore Gateway and use AWS's Web Search Tool in place of `web_search`.